**Who approves a geometry estimate before hours are derived**

Before hours can be derived from a modeled part, an estimator has to review the geometry. The Claude for Manufacturing plugin enforces this in its rfq-to-quote skill by leaving confirmation to a person: the skill never marks an estimate confirmed itself. Each quote line gets one geometry estimate from the design step, written to the `shared/contracts/geometry-estimate.md` contract with `approval.status: draft`. The checkpoint where the estimator takes that draft and makes it a usable basis for hours is Gate 3.